Thirty seconds is the margin Anthropic allows on time-based JWT claims during a Claude Platform Workload Identity Federation exchange. A token that expired two minutes ago is past that margin, and so is one stamped as issued a minute ahead of the current time. This clock-skew leeway covers `exp`, `nbf` and `iat`. Of those three, `exp` and `iat` are on the required list, together with the subject claim `sub`; a JWT missing any of them does not meet verification.